Context-aware agents are a use case Anthropic named for Claude Sonnet 4's 1M token context in its announcement of August 12, 2025. These are agents that maintain context across hundreds of tool calls and multi-step workflows. Anthropic said developers building them on Claude Sonnet 4 can include complete API documentation, tool definitions and interaction histories without losing coherence.